**Q: Which anthropic-sdk-go version knows about the web fetch error for content that's too large? And is `url_sources` in the same one?**

They arrived in consecutive releases of the Anthropic Go SDK. The error code is `content_too_large`, and version 1.72.0 added it for the `web_fetch` tool on 2026-09-10. The `url_sources` addition to the web fetch tool came five days later, in version 1.73.0 on 2026-09-15. Choose 1.73.0 or later if you want both.

Managed Agents followed its own schedule for the second item. Version 1.79.0 (2026-10-07) added `url_sources` to the Managed Agents `web_fetch` tool config.